Token binding for fallback credit depends on the platform. On Amazon Bedrock, Amazon Bedrock (bedrock-runtime) and Claude Models on Google Cloud (Google managed), the token is bound to your caller identity, because these platforms have no workspaces. The token is the value that a Claude refusal returns in `stop_details` and that a retry on another model sends as `fallback_credit_token` to lower its cost. Fallback credit is in beta on the Messages API on all three platforms.